**Ending the current Zoom cobrowse session**

When an application built on the Zoom Cobrowse SDK needs to finish the session that is currently running, it makes one awaited call on its initialized SDK object, here named `cobrowse`:

```javascript
await cobrowse.endSession();
```

No session ID or other argument is passed in this example, which comes from the API reference in the Zoom plugin's `cobrowse-sdk` skill in Anthropic's `knowledge-work-plugins` repository. That reference describes the purpose as "End the current session." and names the method `endSession()`.